ES256 is the default signing algorithm for ID tokens in the Sign in with Claude beta. An ID token is the signed token that an app receives from a sign-in with Claude. Anthropic goes on signing an app's tokens with ES256 until the app is switched to the other algorithm, RS256, in the Claude Console.